Next-token prediction, knowledge, working memory, steerability, and context limits are the five subjects Claude Academy uses to explain both the abilities and the shortcomings of large language models. The goal of studying them is an accurate mental picture of these models. They are taught in AI capabilities and limitations, one of two items in the "Build your AI fluency" group of the "Claude for personal use" collection.